**Linked platforms: access and refresh times**

Linked platforms, at `https://platform.claude.com/keys/linked-platforms`, is the customer-side Claude Console page for Linked billing (beta). Members of the customer's organization can open it if they have the Admin or Billing role. It reports two sets of figures for a linked app. The app's spend this month, measured against the cap, appears within about a minute. The app's cost and usage this month refresh every few hours.